**`CLAUDE_CODE_ENHANCED_TELEMETRY_BETA`**

`CLAUDE_CODE_ENHANCED_TELEMETRY_BETA=1` is the switch that the Claude Agent SDK needs for OpenTelemetry traces. With it set, each step of the agent loop is recorded as a span that you can inspect in your tracing backend. It works alongside `CLAUDE_CODE_ENABLE_TELEMETRY=1` and a trace exporter. Tracing is in beta, which means span names and attributes may change between releases.

```python
OTEL_ENV = {
    "CLAUDE_CODE_ENABLE_TELEMETRY": "1",
    "CLAUDE_CODE_ENHANCED_TELEMETRY_BETA": "1",
    "OTEL_TRACES_EXPORTER": "otlp",
    # ... OTLP transport configuration ...
}
```